**I keep editing `allowed_hosts` every time I attach another MCP server to my Claude Managed Agents agent. Is there a less tedious way?**

There is. In an environment whose networking type is `limited` (deny-by-default), set `allow_mcp_servers: true`. That permits the MCP server endpoints configured on the agent without listing them in `allowed_hosts`.

```json
{
  "networking": {
    "type": "limited",
    "allow_mcp_servers": true
  }
}
```

The flag defaults to `false`, which is why you have been adding each domain by hand. It covers the agent's configured MCP endpoints; other hosts still go in `allowed_hosts`. It also adds no hosts for `web_search` or `web_fetch`, so any site those two tools need has to be listed in `allowed_hosts`.